`--clean` and `--skip-download` are flags of `scripts/build_wheel.py`, the build script of the Claude Agent SDK for Python, and both concern the Claude Code CLI that gets bundled in the wheel. `--clean` cleans the bundled CLI after building. `--skip-download` leaves out the CLI download and uses the existing CLI.

```bash
python scripts/build_wheel.py --clean
python scripts/build_wheel.py --skip-download
```